An access token from `gcloud auth application-default print-access-token` can authorize the removal of an environment when it is sent as a bearer token to `claude.googleapis.com`. The version header and the Managed Agents beta header accompany it, and the project and workspace are named in the path.

```bash
curl https://claude.googleapis.com/v1/projects/$ANTHROPIC_GOOGLE_CLOUD_PROJECT/locations/global/workspaces/$ANTHROPIC_GOOGLE_CLOUD_WORKSPACE_ID/invoke/v1/environments/$ENVIRONMENT_ID \
    -X DELETE \
    -H "Authorization: Bearer $(gcloud auth application-default print-access-token)" \
    -H 'anthropic-version: 2026-10-21' \
    -H 'anthropic-beta: managed-agents-2026-04-01'
```

That request is the Google Cloud (Anthropic managed) form of the beta Delete Environment endpoint.